A request to Claude Tag, where Claude carries out tasks in a workspace's channels and threads, should include a way to check the work. After deciding what success looks like, the requester considers how to tell whether Claude got it right. Options include giving Claude a rubric that describes a good result, asking it to link its sources, and asking it to separate what it verified from what it inferred.